**Q: We need different memory sync settings from the defaults. Can I keep `ant beta:worker run` as the container's entrypoint?**

No. A per-session sandbox in self-hosted Claude Managed Agents (beta) needs an SDK entrypoint in place of `ant beta:worker run` in two cases: when it uses non-default memory sync settings, and when it must serve custom tools.

The replacement entrypoint constructs an `EnvironmentWorker` and calls `handle_item()` in Python, `handleItem()` in TypeScript, or `HandleItem()` in Go. That method reads the same `ANTHROPIC_*` variables a spawn script forwards, including `ANTHROPIC_SESSION_ID`, `ANTHROPIC_WORK_ID`, and `ANTHROPIC_WORK_SECRET`, the per-session credential the worker authenticates with. The environment key still stays out of the sandbox.